**Running a bash skill on a machine without Git Bash**

A Claude Code skill whose frontmatter contains `shell: bash` can't run its injected commands on a machine that lacks bash. Installing Git for Windows is one solution. Editing the frontmatter to read `shell: powershell` is the other. Until one of these is done, Claude Code stops ahead of executing the command and displays ``Skill <name> requires bash (`shell: bash` in frontmatter) but Git Bash was not found``, with the skill's name filled in.